The per-edit check in the Claude Code security-guidance plugin matches the content Claude writes against known risky patterns. Example categories are:

* Dynamic code execution: `eval(`, `new Function`, `os.system`, `child_process.exec`
* Unsafe deserialization: `pickle`
* DOM injection: `dangerouslySetInnerHTML`, `.innerHTML =`, `document.write`
* Workflow files: edits under `.github/workflows/`, which can grant repository-level permissions

These are examples of what the check covers rather than a complete list.